**Reloaded, still seeing the "comment that couldn't be loaded" message. Next step?**

Contact your Anthropic account team, and keep leaving the attestation uncleared. The warning against clearing still applies after a failed reload on the Security posture page in claude.ai: clearing permanently deletes any comment on the attestation and might leave the message in place.

One check helps narrow things down. Ask another member who can attest whether "This attestation may have a comment that couldn't be loaded" appears for them too. If the page merely failed to load comments for you, that member might not see it. If one stored comment cannot be loaded, every member gets the message.